A quality assurance engineer has gathered her team's lint rules, a security checklist and performance notes into a Claude Code plugin. When she hands a review to the plugin's agent, she wants it clear what to cover and which files are available.

The "Agent Integration" example in the plugin-dev plugin's command-development skill, `commands/deep-review.md`, states both in the prompt. It defines the code-reviewer agent's scope as five tasks: static analysis for code smells and anti-patterns, a security audit for potential vulnerabilities, a performance review for optimization opportunities, best practices so code follows standards, and a documentation check. It then lists plugin resources by portable `${CLAUDE_PLUGIN_ROOT}` path:

```markdown
The agent has access to:
- Plugin's linting rules: ${CLAUDE_PLUGIN_ROOT}/config/lint-rules.json
- Security checklist: ${CLAUDE_PLUGIN_ROOT}/checklists/security.md
- Performance guidelines: ${CLAUDE_PLUGIN_ROOT}/docs/performance.md
```

She can copy both lists and swap in her own tasks and file paths.